**Self-test: precedence rules in the `anthropic` Python SDK 1.x**

Version 1.x of the `anthropic` Python SDK has rules for which setting wins when several compete, both for the region of an Amazon Bedrock client and for request headers. Work out each answer before reading it.

**1.** The environment has `AWS_REGION=us-west-2`. Which region does this client use?

```python
client = AnthropicBedrock(aws_region="eu-central-1")
```

*Answer:* `eu-central-1`. The `aws_region=` argument comes first, `AWS_REGION` / `AWS_DEFAULT_REGION` second, and the region of the boto3 session or `aws_profile` last.

**2.** `AsyncAnthropicBedrock(aws_profile="staging")` is constructed with neither region variable set, and the `staging` profile defines a region. Does construction succeed?

*Answer:* Yes. Beginning with 1.x the profile is consulted during region lookup, and its region meets the requirement.

**3.** Same profile, but `AWS_DEFAULT_REGION` is now set. Which region wins?

*Answer:* The environment variable, because it ranks above the profile.

**4.** No argument, variable, session or profile provides a region. What happens on 0.x and on 1.x?

*Answer:* 0.x warned and continued with `us-east-1`. 1.x raises `ValueError` as the client is constructed.

**5.** A header was added as `X-Build`, and `omit` is applied to `x-build`. Is the header sent?

*Answer:* No. Names from `default_headers`, `extra_headers`, `with_options(default_headers=...)` and `ANTHROPIC_CUSTOM_HEADERS` are matched case-insensitively, for removal as well as for replacement by a later entry.

**6.** A custom header has the same name as one the SDK sets itself, written in different capitals. How many lines are sent?

*Answer:* One. The later entry with that name wins, so the custom header takes the place of the SDK's.